A change to the Claude Code settings that a user has synced to Anthropic servers, whether an update or a deletion, shows up in the Compliance API activity feed (`GET /v1/compliance/activities`). The record tells a full wipe apart from other changes, because deleting the whole synced settings store in a single request sets `deleted_all` to true. New or modified settings entries are totaled in `keys_written_count`, and removed ones in `keys_deleted_count`. This record is the `ClaudeCodeUserSettingsUpdated` object, of type `claude_code_user_settings_updated`.